Late on a Friday, a backend engineer switches to the newer copy of Anthropic's Linear integration and types the setup command he remembers from last time, `bun run setup`. That command no longer exists.

In the anthropics/claude-quickstarts version of the Linear × Claude Managed Agents example, `bun run setup` was removed. Claude Managed Agents, Anthropic's hosted runtime for stateful, tool-using agents, has you define an agent and a sandboxed environment once and then run them in sessions. In this version those two definitions live in YAML files matching `agents/linear-assistant/*.yaml`, and they are created with the `ant` CLI (a command-line tool) and a shell script:

```sh
./agents/setup.sh
```

He should look in `agents/linear-assistant/` to see how the agent and environment are defined, then run the script in place of the old command.